**Newer Fable means better reports at a higher price, right?**

That's been my rule of thumb, and I'm about to move a research pipeline from Claude Fable 5.1 to Claude Fable 5.2.

**Answer:** One benchmark showed the reverse on both counts. In Anthropic's DeepResearch Bench II measurement of November 3, 2026, Claude Fable 5.2, run before its release, scored below Claude Fable 5.1 at each effort level and cost less. On the 44 tasks that every setting answered and the judge fully graded, it trailed by 5.8 points at `low`, 7.0 at `medium`, and 4.7 at `high`; none of the three 95% intervals reached zero. Cost per task was lower by 61%, 54%, and 20% at those same levels. Test the upgrade on your own tasks before you switch.